**What's on the checklist at the end of an ib-check-deck report?**

There are five checkboxes. The Deck Check Report template, which the ib-check-deck skill of the Pitch Agent plugin keeps in `references/report-format.md` in Anthropic's anthropics/financial-services repository, closes with a Final Checklist after the lists of critical, important and minor issues. The items cover reconciled numbers, a narrative that matches the data, language that meets IB (investment banking) standards, sourced charts and consistent formatting. In Markdown they read:

```markdown
## Final Checklist
- [ ] Numbers reconciled
- [ ] Narrative matches data
- [ ] Language meets IB standards
- [ ] Charts sourced
- [ ] Formatting consistent
```